**Q: When to batch actions in computer use, and when not to?**

Batch when the sub-actions are self-contained and don't depend on each other's visual outcomes. That is Anthropic's recommendation, from its May 13, 2026 computer and browser use article, for the experimental `computer_batch` and `browser_batch` tools, which execute a list of sub-actions in a single tool call. Its examples of good fits are filling multiple fields in a form, chaining keyboard shortcuts, and scrolling and clicking a known target. Anthropic would avoid batching in exploratory navigation, in error-recovery sequences, and in any workflow where "if action 1 fails I need to re-plan" is a real state.